Two hundred old articles sit on a consulting firm's website next to a growing pile of client stories. The content editor needs them reorganized and many entries rewritten, and she dreads opening each one in turn.

Her site runs on Webflow, where repeating content of this kind lives in CMS collections. The Webflow listing on the Claude marketplace defines CMS collections as the databases behind repeating content like blog posts and case studies. Under "Manage content at scale," it says the Webflow plugin for Claude can set up and restructure those collections and then write and update items in bulk. The editor can describe the new structure she wants in plain language, have the agent restructure the collections, and then ask it to update the items together instead of one at a time.